**The `outputConfig:` argument of `messages->create()` in the Claude PHP SDK**

`outputConfig:` is the named argument through which `$client->messages->create()` receives a raw JSON schema for structured outputs, the feature that makes Claude's response follow a schema sent with the request. Its value has two layers. `OutputConfig::with(format: ...)` is the outer one, and `JSONOutputFormat::with(schema: [...])` is the inner one, which takes the schema as an associative array.

```php
$message = $client->messages->create(
    maxTokens: 1024,
    messages: [['role' => 'user', 'content' => 'Order A-17 shipped today.']],
    model: 'claude-opus-5-6',
    outputConfig: OutputConfig::with(format: JSONOutputFormat::with(schema: [
        'type' => 'object',
        'properties' => ['order_id' => ['type' => 'string']],
        'required' => ['order_id'],
        'additionalProperties' => false,
    ])),
);
```

Every object in the schema needs `additionalProperties` set to `false`, and unsupported schema features return a 400 error.